Why would a Claude Tag Bundle come off a Slack channel that was only supposed to leave Terraform's management? In Anthropic's Terraform provider, a Bundle attachment has a resource of its own, and destroying that resource detaches the Bundle. A `removed` block for the channel resource is therefore only the first step. Look for resources of type `anthropic_beta_claude_tag_bundle_target` that belong to the channel, and substitute a `removed` block with `destroy = false` for each one before running `terraform apply`. The underlying Claude Tag API is a beta for Claude Enterprise organizations only.